Before moving a Claude application to Amazon Bedrock or Google Vertex AI, check whether it uploads files once and then refers to them by ID in its messages. If it does, that part of the design has to change, because the upload-and-reference feature is unavailable on both platforms. The feature in question is the Claude Files API, reached in the TypeScript SDK through `client.files`.